The review checklist of the board-minutes skill in Anthropic's corporate-legal plugin covers more than attendance, resolutions and votes. It also asks the reviewer, before the minutes circulate, to confirm that exhibits are numbered and referenced correctly, to fill in the time of adjournment, and to check on outside counsel review if the company's process requires it. Those items appear as follows:

```
□ Exhibits numbered and referenced correctly
□ Time of adjournment to fill in
□ Outside counsel reviewed? (If required by your process)
```